# Lecture notes: what a Claude API user profile is and who it is for

Start with a language-learning app that includes a support chatbot built on the Claude API. Learners type questions about billing or lessons, and the app's servers call Claude to answer. Those learners are **end customers**: people who use Claude by way of another company's product or platform. Their requests reach Anthropic under the app maker's organization, which makes this app a case for user profiles.

A **user profile** represents a single end customer. The app maker creates one per learner, and Anthropic responds by assigning an ID. The ID is opaque. Whatever details the app maker provided when creating the profile, none of them are held in the ID itself. This ID is what the app sends with each request made for that learner.

Students often assume that separating traffic means naming people. It does not. Anthropic can distinguish one learner's requests from another's without identifying information about either, and the app maker isn't required to share such information to create profiles or to use them.

Now change the example. Suppose the same company drops the chatbot and keeps Claude only for its own staff, who use it to draft lesson outlines. No customer reaches Claude through the company's product anymore. When a company's use of Claude is solely its own, user profiles are not needed.

The test to remember is whom the requests are for. Requests made for learners call for user profiles, while requests made only for the company itself do not.